Ana, a customer success manager, remembers that someone filed a Linear task about invoices months ago but cannot recall its number, team or owner. She asks a developer to look it up by the words alone.

Full-text issue search in the Linear GraphQL API is `searchIssues(term, first, after, filter, includeComments)`, according to the linear-api skill's reference in Anthropic's claude-tag-plugins repository. The developer puts Ana's word in `term`, pages through results with `first` and `after`, and can narrow them with `filter`. The field also takes an `includeComments` argument.

An old script in the developer's folder calls `issueSearch(query, first, after)` instead. The reference describes that as an older search field with the same idea. Its search text goes in `query` rather than `term`, and its listed arguments do not include `filter` or `includeComments`.